# From single-member enums to constants: what changed in Claude API Java SDK v3

A JSON object such as a Managed Agents text block carries a `type` field that can only ever be `"text"`. Earlier Java SDK versions modelled that with a nested enum class, `BetaManagedAgentsTextBlock.Type`, whose only member was `TEXT`. Java SDK v3, which uses API version `2026-10-21`, removes these one-value enums. The JSON that the SDK sends and reads stays the same.

**The pattern being adopted.** `TextBlockParam` already worked this way: its `type` is a `JsonValue` that the builder fills in. In v3 the affected classes copy that behavior. Other SDKs made the matching move toward their own text block class. PHP now uses a string that defaults to the one value, like `Anthropic\Messages\TextBlockParam`, and Ruby v2 declares a constant, like `Anthropic::TextBlockParam`.

**Where to look.** Nearly all of the removed Java enums are the `type` of a class under `com.anthropic.models.beta`, in these packages: `agents`, `deploymentruns`, `deployments`, `dreams`, `environments`, `memorystores`, `sessions`, `userprofiles`, and `vaults`. On those classes the `type()` accessor is gone. Call `_type()`, which returns a `com.anthropic.core.JsonValue`.

**The boundary.** Only required fields are converted. An optional `type` keeps its enum, as on `BetaManagedAgentsBashToolConfigParams`, so code that sets it with an enum member needs no edit.

**Unions.** A union is a class that holds one of several variants. Its `is*()` methods, its `as*()` methods and its visitor don't change in v3, so they remain the way to tell variants apart. What unions do lose is the overload that accepted a removed enum, such as `ofAlwaysAllow(type)`, where the variant class has no required field left.